**An 80% production cost reduction in tested markets**

Production costs had already fallen by 80% in tested markets, one company reported, after it used Claude to assemble personalized travel itineraries. The method was to extract geospatial data from the company's content libraries, quickly producing itineraries that staff would have needed days to craft by hand. The figure is a claim by Chris Whyde, Senior VP of Engineering and Data Science, whom Anthropic quotes in its presentation of Claude on Amazon Bedrock.